**What does the Conviso MCP Server do, and is it read-only?**

It is not read-only. The Conviso MCP Server is a plugin listed in the Claude marketplace, and it exposes the Conviso Platform to MCP clients so that they can both read and write Conviso Platform data. The data it covers includes companies, projects, issues, assets, tickets, requirements, applications, scans, supply chain, AI-pentest and threat modeling. On the reading side it offers tools such as `get_companies` and `get_issues`. On the writing side it has a generic allowlisted mutation engine plus curated shortcuts for the most common writes, such as changing an issue's status. The marketplace listing has an "Add to Claude" button.